**Telling taxable accounts from tax-advantaged ones**

To know whether an account in a portfolio review is taxable, look at how it is registered at the custodian. A retirement registration, such as an IRA, rollover IRA, Roth IRA or 401(k), marks the account as tax-advantaged, whereas an account registered as individual, joint or trust is taxable. When the registration points to neither category, the status is unknown and Claude is to say so. This rule belongs to portfolio-rebalance-review, one of the skills in Anthropic's Claude for Financial Advisors plugin.